**Not now**

**Not now** puts aside a message that Claude drafted for you on a card in a Cowork project. With your next message, Claude is told not to send the draft unless you ask for that. The option belongs to projects in organizations that deploy Claude Desktop with their own model provider and have turned on the project coordinator.